# Setting up an Anthropic SDK for Claude Managed Agents

Claude Managed Agents, a beta feature of Claude Platform with the beta header `managed-agents-2026-04-01`, runs autonomous agents in a sandbox. An application that drives it through an Anthropic SDK first needs the package for its language.

| Language | Install command |
| --- | --- |
| Python | `pip install anthropic` |
| TypeScript | `npm install @anthropic-ai/sdk` |
| Go | `go get github.com/anthropics/anthropic-sdk-go/v2` |
| C# | `dotnet add package Anthropic` |
| Ruby | `bundle add anthropic` |
| PHP | `composer require "anthropic-ai/sdk" "guzzlehttp/guzzle:^7"` |
| Rust | `cargo add anthropic`, then `cargo add tokio --features macros,rt-multi-thread` |

Two rows bring in a second package. The PHP command adds Guzzle at the `^7` constraint, and the Rust pair adds Tokio with its `macros` and `rt-multi-thread` features.

Java projects declare the SDK in a build file. The group ID is `com.anthropic`, the artifact ID is `anthropic-java`, and the version here is 3.27.0. A Maven project lists those three values in a `<dependency>` element, while Gradle takes one line:

```kotlin
implementation("com.anthropic:anthropic-java:3.27.0")
```

## What comes after installation

A first session takes four steps, each with its own namespace in the Python SDK:

1. Create an agent, which defines the model, system prompt and tools, under `client.beta.agents`.
2. Create an environment, which defines the sandbox where the agent runs, under `client.beta.environments`.
3. Start a session, a running agent instance that references both, under `client.beta.sessions`.
4. Send a message and stream the response under `client.beta.sessions.events`.

The order follows from the references. The session is created from the agent's ID and the environment's ID, and the event calls take the session's ID.